**Timeline: where freshness checks occur in legal-builder-hub**

The legal-builder-hub plugin in Anthropic's claude-for-legal repository checks how current a community legal skill is at several points. Two frontmatter fields drive most of the checks: `last_verified`, the date the author last confirmed the bundled references, and `freshness_window`, how long that confirmation is good for.

**At cold-start.** During the hub's first-run interview, the user sets freshness thresholds. These may be tighter than an author's `freshness_window`, and whichever is tighter wins. An author's window is a ceiling that the user can clamp down on, not a floor.

**At review.** The skills-qa review gives a rating of "Some Concern" to any skill that bundles `references/` but declares no `last_verified`.

**At install.** The hub handles frontmatter as data from an external publisher and does not follow it as instructions. A freshness value outside the strict accepted shapes is ignored, replaced with `unknown` and reported as a finding. Free-form prose, multi-line strings, directives, role-change language, unusual unicode or encoded content is rejected. In that case the installer logs the raw value truncated and quoted, never interprets it, and counts the field as missing. A skill lacking the freshness fields is flagged "freshness unknown", and the user is warned.

**Before running.** The skill-installer compares `last_verified` with `freshness_window` before executing. When the skill is past its window, a warning appears before it runs. A skill flagged "freshness unknown" produces a warning at invocation as well as at install.

**During updates.** The auto-updater regards a stale `last_verified` as a reason for re-verification, even if the git SHA is unchanged.